The `timeout` setting of the Anthropic Ruby SDK, given in seconds on `Anthropic::Client` or in `request_options`, includes queue time. Queueing begins when all available connections in the client's HTTP connection pool are checked out; a new Claude API request then waits for a connection to become available, and that wait is counted toward its timeout.

```ruby
# Time waiting for a pooled connection counts toward these 20 seconds
anthropic = Anthropic::Client.new(timeout: 20)
```